**Scenario: a new hire joins a Claude Team plan partway through the billing month**

A design studio has a Claude Team plan with three Standard seats and two Premium seats. Team plans include monthly Claude API credits, and one of the studio's Owners claimed them. On claude.ai she went to **Organization settings > Billing**, picked a Claude Console organization in the **API credits** section, and accepted the program terms by linking. She qualified because she is an Owner on the plan (the Primary Owner also qualifies) and holds the Billing role in that organization (Admin also qualifies).

At $20 USD per Standard seat and $100 USD per Premium seat, the studio receives $260 USD a month.

Ten days into a billing month, the studio hires an engineer and adds a Premium seat. The engineer asks two questions.

*Does the balance grow today?* It doesn't. Every monthly credit, the first one included, reflects the seats on the plan at the start of that billing month. The new seat shows up in the next month's credit, which will be $360 USD. Further seats raise the total only as far as the $500 USD cap.

*Is $100 USD of that reserved for me?* No amount is reserved. Credits for all seats are pooled into one monthly balance, and all usage of covered products in the linked organization draws from it. If the studio wants to cap what the engineer's new project spends, it gives the project its own workspace and sets that workspace's spend limit.